**Is there a concrete example of Doppel's Claude agent catching something ordinary scanners missed?**

Anthropic's Doppel case study describes an early test in June. Doppel pointed its investigation agent, then running on Claude Sonnet, at a suspicious subdomain that had zero detections and that every scanner read as an error page. The agent made up a subdomain, saw it resolve to the same IP address, and identified that the attacker was using wildcard DNS to create a separate lure for each victim. It also noticed that the "410 Gone" error page was still loading content, which marked it as a decoy. Starting from that one URL, the agent mapped a dozen lures aimed at employees of specific companies and pinpointed the single abuse report that would take all of them down.